**Q: New to this. If my app changes an old message, does the Claude API reject the request or just carry on?**

On models with preserved thinking (Claude Sonnet 5.5 and later, for example), that depends on `prefix_mismatch_behavior`. Each `thinking` block is bound to the conversation before it, so editing an earlier turn causes a mismatch.

With `"error"`, the request fails loudly with a 400. That suits a harness where a mismatch can only mean a bug. With `"drop_block"`, the request is still served, but the reasoning after the edit point is lost. That is degraded service, so treat it as a production stopgap. Set one of the two explicitly, and keep `"error"` out of production while a known cause of mismatches is still unfixed.